A developer maintaining an internal dashboard for a university department sees an empty name column in the table of failed attempts to open documents in Claude projects. He suspects his own parsing code.

His code is reading a retired field. On the Compliance API activity `claude_project_document_access_failed`, returned by `GET /v1/compliance/activities`, the `filename` field is deprecated and no longer populated.

The name now has to be looked up separately. Where the activity includes `claude_project_document_id`, a tagged ID such as `"claude_proj_doc_01HX..."`, the dashboard can resolve the name through the Compliance API project documents endpoint. That ID is absent when the failed request did not carry a well-formed document identifier. Those rows have no document ID to look up, so the dashboard can show the targeted `claude_project_id` instead.